**User-level attempts to change the Auto mode classifier model**

A user of Claude Desktop on 3P can't change which model classifies Auto mode actions through their `~/.claude/settings.json`, since tasks and Code sessions both disregard the value there. The same holds for a shell profile, the device's environment variables, and variables saved in Code. Those three sources carry a version exception: on releases older than Claude Desktop 5.11492.0, a Code session could pick the value up from them. The value in question is Claude Code's environment variable `CLAUDE_CODE_AUTO_MODE_MODEL`.